# Troubleshooting: A Claude Agent Continues After Something Went Wrong

These entries share one cause. The agent took an action, and nothing showed Claude the result. The remedy is *environment inspection*: giving Claude a way to observe what its actions did.

**Symptom: Claude's next step doesn't match the state of the interface.**
Clicking or typing with computer tools changes the interface, but Claude does not inherently know how. One click may lead to another page, while a different one opens a menu. With no view of the outcome, Claude can neither determine whether the action worked nor plan well for what comes next. Make sure Claude gets to see the interface after it acts.

**Symptom: a video creation agent finishes videos with dialog in the wrong place.**
Add a timing check to the system prompt. Tell Claude to run whisper.cpp with the bash tool and produce caption files that include timestamps, which it can use to verify where dialog falls:

```text
Use the bash tool to run whisper.cpp and generate caption files
with timestamps to verify dialog placement.
```

**Symptom: the video agent tries to upload files it never examined.**
Instruct Claude to look at the files ahead of the upload attempt:

```text
Check file sizes and formats before attempting uploads.
```

**What to expect after the fixes.** Inspection steps like these help Claude catch errors early and ensure that the final output meets expectations. An agent that has them is more reliable and more self-correcting, and it can handle unexpected results gracefully.